A release manager at an industrial software vendor oversees two very different lines of work in one repository. On some branches developers build new functionality, and on others they prepare versions for shipping. A single set of instructions for the team's AI coding tool fits neither well.

Anthropic's guide "Scaling agentic coding across your organization" has a suggestion for this case, involving CLAUDE.md, the special file that Claude automatically pulls into context when a new Claude Code conversation begins. For projects with significantly different development patterns across branches, such as feature branches and release branches, it suggests considering branch-specific CLAUDE.md content that reflects the current development focus.

The advice is conditional on the differences being significant. Because his branches do differ that much, he drafts separate CLAUDE.md content for the release branches that describes their focus.